The example storefronts in Claude for commerce run over fictional data, so an agent adapted from this open-source blueprint needs eval cases drawn from your real catalog. It also needs something to run those cases and a check in CI. The blueprint's Claude Code plugin generates a suite containing a runner, initial cases against your catalog, and a replay gate for CI when you enter:

```
/author-commerce-evals
```